**Surely any route to Claude means having an Anthropic organization? We want the version Google runs on Agent Platform.**

That version has none. Claude Models on Google Cloud (Google managed) involves no Anthropic organization at all. What it does require is a service on your Google Cloud project: enable the Agent Platform API, `aiplatform.googleapis.com`. The Anthropic organization belongs to the other offering, Claude Models on Google Cloud (Anthropic managed), in which Anthropic operates the Claude API. That offering comes with a new Anthropic organization for your project, and the services to enable for it are covered by its own account setup steps.